**We restrict which API providers people can use with Claude Code. How would I see in telemetry that someone hit that restriction?**

Query the `claude_code.managed_settings_resolved` OpenTelemetry event for `managed_settings.trigger` equal to `"refused"` and `error.type` equal to `"provider_not_allowed"`. Claude Code reports that value when the managed `allowedProviders` list doesn't permit what the session would do. That covers two situations: the session would use an API provider that isn't allowed, or it would send a provider's traffic to a host the list doesn't allow.

Mind the versions. The event itself exists from Claude Code v2.1.274, but the `"provider_not_allowed"` value requires v2.1.285 or later. An interactive session in an untrusted folder doesn't export the refusal event.